**The `~/.local/bin/claude` launcher in Claude Code**

`~/.local/bin/claude` is the launcher that the Claude Code native installer creates and manages on macOS and Linux. It is a symlink that points into `~/.local/share/claude/versions/`, the folder where installed versions live. You can replace the symlink with a script of your own, and neither background auto-update nor `claude update` will overwrite that script. Updates continue to add new versions under `versions/`, but the version you actually run is whichever one your script starts.